A graduate student writing about software ecosystems wants to see, in one file, which user-made extensions for Claude Code and Claude Cowork are on offer, and she wants to know where that list comes from.

In the GitHub repository anthropics/claude-plugins-community, the file is `.claude-plugin/marketplace.json`, which lists the community plugins available to install. The repository's README calls the repo a read-only mirror of the community plugin marketplace, so the list does not originate on GitHub. The file is synced nightly from Anthropic's internal review pipeline. She should note one caveat in her write-up: the repository is deprecated and will be archived and then deleted, and its README points to claude.ai/plugins for finding plugins.